**Documents go in the reply: breakdown-to-next-report**

The breakdown-to-next-report skill in the Claude for Manufacturing plugin tells Claude to print every document it produces in the reply, in full. Saving a copy to a file as well is allowed, as Word or Excel per `../../shared/replies.md` and never as `.txt`. A file in place of the reply is not allowed. The skill explains that the person reads the reply, where every delimited block and outbound check lives, so a document only on disk has been neither seen nor checked.